**Q: Why does the litigation-legal plugin's setup care which side I usually represent? It seems like something it could ask on each matter.**

Several kinds of work depend on the answer. The `cold-start-interview` skill in the litigation-legal plugin from anthropics/claude-for-legal gives the reason directly: risk calibration, demand-letter posture, discovery stance and chronology framing all differ by side. So it asks whether you mostly represent plaintiffs (asserting claims), defendants (responding to claims), both, or whether it varies by matter.

Asking during setup also saves repetition. The practice profile, the CLAUDE.md file that the interview writes, carries your default side, so downstream skills don't have to ask every time. If you answer both or varies, a default is captured and per-matter skills may ask again.